Claude Opus 4.5, API name `claude-opus-4-5-20251101`, was deprecated on November 23, 2026, which leaves it functional but no longer recommended. Its listed retirement date is January 22, 2027, applying to the Claude API, Claude Platform on AWS and Claude Models on Google Cloud (Anthropic managed). Microsoft Foundry has an exception: February 22, 2027 for Azure subscriptions that sent requests to the model before January 22, 2027. Partner-operated platforms set their own dates.